Claude Duet, Anthropic's proactive agent, is built to check with the user before it takes important actions, Anthropic said on December 10, 2026. Sending an email and making a purchase are the company's examples of such actions. Anthropic also warned that Claude Duet "won't always ask first," and gave running a task the user has scheduled as one case.